**I thought the Agentforce ADLC plugin only had a hook that fires once a tool has finished. True?**

Not quite: it has a hook on each side of a tool call. The Agentforce ADLC (Agent Development Life Cycle) plugin in the Claude marketplace includes two hooks. `PreToolUse` runs before a tool call, and `PostToolUse` runs after a tool call. The one you had in mind is `PostToolUse`, and `PreToolUse` is its counterpart on the earlier side. These two hooks come alongside the plugin's seven skills and four agents for working with Agentforce `.agent` files.